An accounts-payable tool uses Claude to pull totals from supplier invoices, and each test case starts from a PDF. When a case scores badly, the developer digs through folders to find the invoice and compare it with Claude's answer. He would rather see the document in the same place as the transcript.

The claude-api skill's build-eval workflow has a slot for input artifacts, the files that a case consumes. They go on the case's row in `results.jsonl`, in an `attachments` list:

```json
"attachments": [{"kind":"pdf","ref":"baseline/inputs/case_3.pdf","alt":"source doc"}]
```

Here `kind` gives the file type and `ref` gives the path relative to the flow root, `.claude/hillclimb/<flow>/`. The full viewer, `build-report.mjs`, renders input attachments above the first user turn, so the invoice sits directly before the conversation. The lite report does not render attachments, and there he opens the `ref` path directly.